To search clinical trials, Claude has `search_amass_trialcore_records`; for drugs, `search_amass_drugcore_records`; and for genes, `search_amass_genecore_records`. Publications and conference abstracts are searched with `search_amass_biomedcore_records`, FDA and EMA approvals with `search_amass_regulatorycore_records`, and patents (a Preview collection) with `search_amass_patentcore_records`. Each tool matches one of six data collections, called Cores, and all six tools belong to the Amass Connector in the Claude marketplace.